**Q: When searching for an OpenSciEd lesson by its title, I'd expect that putting the grade and unit numbers into the title search narrows things down. Is that what the `k12-lesson-differentiation` skill does?**

No, it does the opposite. When a lesson's title is known but its curriculum position isn't, Anthropic's `k12-lesson-differentiation` skill tells Claude to call the Learning Commons Knowledge Graph tool `find_curriculum_lessons` with `lessonName`, passing only distinctive content words from the title and omitting grade, unit and lesson numbers:

```
find_curriculum_lessons(author="OpenSciEd", lessonName="<words from the lesson title>")
```

The title may come from the teacher naming the lesson or may be visible in an uploaded or fetched lesson. Results come back with the best match first.